**A pasted ID that returns 400**

A help-desk console lets support staff paste a session ID and view its transcript. A technician clips the first characters while copying. The developer expected a "not found" result, but the console shows an unhandled 400 Bad Request.

The Compliance API separates malformed IDs from unknown ones. A session ID that is not well formed returns 400 instead of 404. The expected form depends on the kind of session:

| Session kind | Where it runs | Identifier |
| --- | --- | --- |
| Local | Users' machines | `clls_` |
| Remote | The cloud | `cse_` |

The 404 messages `Local session not found.` and `Remote session not found.` apply to well-formed IDs that match nothing readable. The console should handle the 400 by asking for a corrected ID, since the request must be fixed before it is resent.